Telling Claude that a weather lookup exists and needs a city takes three pieces: what the tool is called, what it does, and a JSON Schema for its input. In the Claude Messages API these are `name`, `description` and `input_schema`, and the object that carries them is an entry in the request's `tools` array.

```json
"tools": [
  {
    "name": "get_weather",
    "description": "Get the weather forecast for a city.",
    "input_schema": {
      "type": "object",
      "properties": { "city": { "type": "string" } },
      "required": ["city"]
    }
  }
]
```